**Q: Our company buys Claude through Microsoft Foundry, and a sister team uses the Google-managed offering on Google Cloud. What do we each get for reasoning?**

Both teams get the same coverage. Microsoft Foundry and Claude Models on Google Cloud (Google managed) each offer thinking, Claude's step of working through a problem before it answers, on all models through the Messages API. Defaults and accepted `thinking` values still depend on the model.

Managed Agents isn't listed for thinking on either platform. Watch the naming on Google Cloud: the separate offering Claude Models on Google Cloud (Anthropic managed) lists thinking for both the Messages API and Managed Agents, as do the Claude API and Claude Platform on AWS.